A wedding-speech drafting app was built around Claude Opus 4.7, and its developer is writing the Azure setup guide with "Hosted on Azure" filled in for every deployment.

That line is wrong for this model. In Microsoft Foundry, these models cannot be hosted on Azure and run only hosted on Anthropic:

- Claude Opus 4.7 (`claude-opus-4-7`), Opus 4.6 (`claude-opus-4-6`), and the deprecated Opus 4.5 (`claude-opus-4-5`)
- Claude Sonnet 4.6 (`claude-sonnet-4-6`)
- Claude Fable 5.2 (`claude-fable-5-2`), Fable 5.1 (`claude-fable-5-1`), and Fable 5 (`claude-fable-5`)

Claude Opus 5.6 and the Claude Mythos 5, 5.1, and 5.2 models share the restriction. Keeping Opus 4.7 means inference runs on Anthropic infrastructure with the Global Standard deployment type. If the developer prefers Azure hosting, the guide must name a different model, for example Claude Opus 4.8 (`claude-opus-4-8`).